# Retrospective: three blockers in a self-hosted rollout on Claude Platform on AWS

**Background.** The data tooling group moved an agent built on Claude Managed Agents (beta) to a self-hosted environment (`config.type: "self_hosted"`). In that mode tools execute in the group's own container, driven by a worker that polls Anthropic's work queue. Claude Platform on AWS supports this setup, but three assumptions held up the launch.

**Blocker 1: the wrong credential.** An engineer generated an environment key in the Console and gave it to the worker. Console-generated environment keys do not work against the AWS endpoint. A worker on AWS authenticates with AWS IAM (SigV4) or with an API key generated in the AWS Console, and the group chose IAM. The same limit exists on Claude Models on Google Cloud (Anthropic managed): self-hosting is supported there too, Console environment keys are not, and the worker uses Google Cloud credentials.

**Blocker 2: the missing policy.** The IAM principal had no permission for self-hosted work. The fix was to attach the managed policy `AnthropicSelfHostedEnvironmentAccess` to the worker's principal. The Google Cloud counterpart is `roles/claude.user` on the project, which covers every workspace in that project.

**Blocker 3: the memory store.** The agent had been tested in a `cloud` environment with a memory store attached. On Claude Platform on AWS, a session on a self-hosted environment cannot have one, and the request is rejected at session create. Sessions on `cloud` environments attach memory stores as usual, both on AWS and on Claude Models on Google Cloud (Anthropic managed).

**Outcome.** Agents that depend on a memory store stayed on a `cloud` environment. The remaining agents moved to the self-hosted environment, with no memory store on their sessions.